"Confirm Event/State Handling" is a step in the Video SDK iOS runbook of the partner-built Zoom plugin, a Claude plugin in Anthropic's knowledge-work-plugins repository. It gives three pieces of advice for a Zoom Video SDK iOS app. Participant state should be keyed by user/session IDs. Subscribe and unsubscribe transitions should be reconciled for video, audio and share streams. Reconnect and device-change events should be treated as first-class state transitions.